An open-source maintainer, Jonas, follows a house style in which every release tag's annotation reads "Release" plus the version number. He doesn't want to edit his script with a new number each time he ships his Claude Code plugin.

`claude plugin tag` creates an annotated git tag, a tag that carries a message, and its `-m, --message <msg>` flag sets that message. Inside the message, `%s` stands for the version:

```bash
claude plugin tag -m "Release %s"
```

For version 1.0.0, the annotation becomes `Release 1.0.0`, and the same line keeps working for later versions. Without the flag, the message defaults to `<name> <version>`, such as `formatter 1.0.0`. The flag affects the annotation text, while the tag itself is still named `<name>--v<version>`.